Priya runs marketing alone for a small furniture workshop. On a normal day she studies competitors' ads, checks how her own ads performed, adjusts campaigns, lines up social posts and works with online creators. She already uses Claude and wonders whether one add-on could cover these jobs together.

Hermoso is a plugin listed in the Claude plugin marketplace at claude.com/marketplace/plugins/hermoso. According to its listing, it lets a user do advertising and marketing work from Claude by putting seven Hermoso connections in one plugin. Those connections include Ad Research, Ads Reporting, Ads Manager, Social Scheduler and Creator Campaigns.

For Priya, the bundling is the relevant part. The jobs she does separately line up with named connections inside the single Hermoso plugin: research, reporting, campaign management, post scheduling and creator work, all of which the listing says can be done from Claude.